Claude Managed Agents, Anthropic's hosted agent service, provisions one sandboxed container for each session, where a session is a single run of an agent. The agent's tools execute in that container. Provisioning is per session, so the unit that receives a container is the run and not the agent definition. The exception is an environment of type `self_hosted`, where the tools execute on the developer's own worker.